Estimating the cost of running Claude through Claude Platform on AWS, where Anthropic manages the infrastructure and billing is integrated with AWS Marketplace, means looking up the pricing for that platform. Anthropic's pricing page has a part devoted to Claude Platform on AWS. The unit whose rates appear there is the Claude Consumption Unit.